A developer on a bank's internal tools team has downloaded a folder of deal-making tools for Claude and needs to get it running before a demo to the bankers. He has two questions: how to load it, and whether it can live inside a project.

The folder is the Investment Banking Plugin from Anthropic's `anthropics/financial-services` repository, and there are two ways to install it. The first is to start `claude` with the `--plugin-dir` flag pointing at the plugin's folder:

```bash
claude --plugin-dir /path/to/investment-banking
```

He replaces `/path/to/investment-banking` with the real location on his machine. The second way is to copy the plugin into the project's `.claude-plugin/` directory. That option answers his second question, since the files then sit with the project itself. In the repository, the plugin is found at `plugins/vertical-plugins/investment-banking`.